A block with `"type": "document"` represents a PDF in Claude's Message Batches API exactly as it does in an ordinary Messages API call. Its `source` declares the type `base64`, the media type `application/pdf`, and the encoded file under `data`. The block goes in the `content` of a `user` message, before the `text` block with the prompt. In Python, with the encoded PDF in `pdf_data`:

```python
message = {
    "role": "user",
    "content": [
        {
            "type": "document",
            "source": {
                "type": "base64",
                "media_type": "application/pdf",
                "data": pdf_data,
            },
        },
        {"type": "text", "text": "Describe the charts in this report."},
    ],
}
```